"Draft a spec by interview" is a Claude Code prompt library entry in which you ask Claude to question you about a feature and then write the specification to a file:

```text
I want to build per-workspace rate limits. interview me about implementation, UX, edge cases, and tradeoffs until we have covered everything, then write the spec to SPEC.md
```

The prompt names the feature, the four topics to cover, the point at which the interview ends, and the output file. Put your own feature in place of the rate limits.